Members of a coworking space can all edit a "house notes" page, and the room-booking assistant, built on the Claude API, receives that page as a system message. Any member could thus write text that the assistant takes as an order from its developer.

Claude follows a system message as the developer's own instruction. Text that other people can edit, and that the user would not expect Claude to trust, must therefore stay out of system messages and out of the text of user messages. In new conversations it also stays out of the top-level `system` field.

The right container is a `tool_result` block, and moving the notes there is a safety fix. New conversations should use that form from their first turn. Running conversations need more care, because taking a file out of `system` or the opening message invalidates their earlier thinking.